Hermoso Ads Reporting is a plugin for Claude, listed in the Claude marketplace and made by Hermoso AI. It brings ad reports and website analytics together in one answer, so that a user can see what to scale, pause or fix. The plugin is read-only, meaning that it reads performance data and does not change it. Using it requires a Hermoso account, which is free to start.